Someone stuck on an scvi-tools problem has four resources to consult. Reference material is at https://docs.scvi-tools.org/, and tutorials are on the same site at https://docs.scvi-tools.org/en/stable/tutorials/index.html. The project's GitHub issues are kept at https://github.com/scverse/scvi-tools/issues, while the Discourse forum runs at https://discourse.scverse.org/. All four links appear under getting help in the scvi-tools troubleshooting guide of the bio-research plugin from Anthropic.